**The names blur together for me: Datadog, Dynatrace. Is only one of them hooked up for Claude tracing, and how do they differ?**

Both are partner platforms for Claude OpenTelemetry traces, so neither is left out. Datadog offers AI-powered observability and security. Dynatrace offers observability built for the age of AI. Security is named in Datadog's description and not in Dynatrace's.

OpenTelemetry is the vendor-neutral standard that the Claude API and the Anthropic SDK use to trace Messages API requests, tool uses and Managed Agents sessions. With those traces in either product, you can debug failed or slow requests and track token spend and latency. Delivery uses the OpenTelemetry Protocol (OTLP), and any other platform that accepts OTLP is also a valid destination.